Two boolean switches describe share options in the Zoom Video SDK for Windows, one concerning device audio and one concerning optimization for shared video. They are named `isWithDeviceAudio` and `isOptimizeForSharedVideo`, and they belong to the struct `ZoomVideoSDKShareOption`. Cursor information lives elsewhere, according to the Zoom plugin's Windows API reference in anthropics/knowledge-work-plugins: integer `x` and `y` fields are included in `ZoomVideoSDKShareCursorData`.

```cpp
ZoomVideoSDKShareOption option;
option.isWithDeviceAudio = true;
option.isOptimizeForSharedVideo = false;
```